**`~/.claude/statusline.sh`: installing a Claude Code status line script**

`~/.claude/statusline.sh` is a typical location for the script that draws Claude Code's status line, the bar at the bottom of the interface. A Python or Node.js script uses a `.py` or `.js` extension instead. After saving the file, make it executable and then add its path to your Claude Code settings.

```bash
chmod +x ~/.claude/statusline.sh
```

```json
{
  "statusLine": {
    "type": "command",
    "command": "~/.claude/statusline.sh"
  }
}
```